`betas` is an optional argument of the `anthropic_beta_memory_store` data source in the Anthropic Terraform provider. It is a list of strings, and each value is sent in the `anthropic-beta` header. These values are additional: the data source always sends `agent-memory-2026-07-22`, and the provider's own `betas` are sent as well. A configuration that omits the argument, like the one below, still sends `agent-memory-2026-07-22`.

```hcl
data "anthropic_beta_memory_store" "example" {
  memory_store_id = "memstore_..."
}
```